**Q: My disk isn't read-only and I own these files, so why does Claude Code report `Read-only file system` when Claude tries to save something?**

If Bash sandboxing is on, the restriction can come from the sandbox. Claude's shell commands run in a sandbox that limits where they can write, and a command can fail in two situations: it writes outside the writable folders, or it writes to a protected path such as `.git/config`.

The wording of the failure varies. Any of these can appear when a write is blocked:

- `Read-only file system`
- `Device or resource busy`
- `Operation not permitted`

Press `Ctrl+O` to open the transcript viewer and read the failed command's error. Find the path it tried to write to, since the fix depends on that path.